**`approval_required`** and **`workspace_policy_violation`** are two error codes that the Claude Admin API can return when you attach a customer-owned Amazon S3 bucket to a workspace for Enterprise Frontier Safeguards (EFS), which is in beta. The first says that your organization doesn't have Anthropic's approval to turn off Anthropic Human Review. The second says that your organization's own policy refuses the request, for example because that policy requires Anthropic Human Review. Both appear in `error.details.error_code`.